**Getting Claude's final response in a Claude Code hook**

A notification or read-aloud hook on Claude Code's `Stop` event needs the words Claude just finished writing. Opening the file at `transcript_path` is unreliable for this purpose: depending on the version, the final message may be missing from the transcript when `Stop` fires. The text of the final response is also delivered directly in the hook's JSON input, and the field to read is `last_assistant_message`:

```json
{
  "hook_event_name": "Stop",
  "last_assistant_message": "I've completed the refactoring. Here's a summary..."
}
```